**Quick rundown please: the control types in claude.ai Security posture, and who or what decides each.**

Three kinds exist, and they differ in where the result comes from.

An **automatic control**, such as `sso_enabled`, is decided by an automatic check of its current value against the recommended value. The exception is when an attestation (a person's recorded statement about the control) is in effect.

A **manual control**, such as `oauth_conditional_access`, is decided by a person, since Anthropic cannot read the setting.

An **information-only control**, such as `allowed_invite_domains`, is decided by nothing. It has no recommended value, so Security posture reports it and gives it no rating.